A project coordinator at a construction firm spends part of every week switching windows. She plans work in Claude, then leaves it to look up who runs which crew, and leaves again to see how many vacation days she has left before booking a trip. Her company keeps its HR records in UKG, and she would like those answers in the conversation she already has open.

UKG Bryte, a plugin listed in the Claude marketplace, is built for this. It brings an organization's UKG HR and workforce data into Claude. With it, she can find people and org charts, check time-off balances, and request and track time off. The listing has an "Add to Claude" link. UKG Bryte is in Beta Early Access, so a UKG customer administrator at her firm would apply for access.